**`/review` and `/code-review` in Claude Code**

`/review` became an alias of `/code-review` in Claude Code 2.1.223, released August 6, 2026. `/code-review` reviews the current diff or a pull request, and `/code-review ultra` runs a deep cloud review.

```
/code-review <level> <pr#>
/code-review high
/code-review ultra
```

The release also changed `/code-review` typed with no effort level to reuse the level typed last. Typing a level, such as `high`, changes it.